Auto-compaction is how Claude for PowerPoint, Anthropic's PowerPoint add-in, handles long sessions. Longer conversations are automatically compacted into new conversations so that they do not run out of context. Because the add-in manages this for the user, a single conversation can span an entire workflow. The support article "Understanding usage and length limits" has more on these limits.